"How do I pause my box?" arrives hundreds of times a week at a meal kit subscription service, phrased a little differently each time. The support staff paste the same answer over and over, while billing disputes that need real judgment sit waiting in the queue.

A high volume of repetitive queries like this is one of the key indicators that part of a customer support process should be automated with a large language model such as Claude. Claude excels at handling a large number of similar questions efficiently, which frees human agents for the more complex issues. For the meal kit developer, the path on Claude Platform is a support chatbot built on the Claude API. The developer outlines the ideal chat, lists the tasks Claude should perform, including answering the recurring questions, and supplies the necessary product information in Claude's context.